**It's the 28th, our app is down because we reached the Claude API tier spend cap, and I figure it unlocks 30 days after we hit it. Correct?**

The pause follows the calendar, not a 30-day timer. After an organization reaches the monthly spend cap of its usage tier, Claude API usage stays paused until 00:00 UTC on the first day of the next month. From the 28th, that is a matter of days. Note that the boundary is midnight UTC, which may differ from your local midnight, and the 429 error message states the exact time access returns. If the app can't stay down that long, request a higher limit: moving to a higher tier restores access before the month turns over.